**I assumed Claude Managed Agents sessions were limited to the newest Opus. Can I use Haiku or an older Sonnet instead?**

Yes. Claude Managed Agents sessions (beta) support 20 models across five families:

- Haiku: `claude-haiku-5-5`, `claude-haiku-4-5-20251001`
- Sonnet: `claude-sonnet-5-6`, `claude-sonnet-5-5`, `claude-sonnet-5`, `claude-sonnet-4-6`
- Opus: `claude-opus-5-6`, `claude-opus-5-5`, `claude-opus-5`, `claude-opus-4-8`, `claude-opus-4-7`, `claude-opus-4-6`, `claude-opus-4-5-20251101`
- Fable: `claude-fable-5-2`, `claude-fable-5-1`, `claude-fable-5`
- Mythos: `claude-mythos-5-2`, `claude-mythos-5-1`, `claude-mythos-5`, `claude-mythos-preview`

Two of these IDs carry a date suffix, `claude-haiku-4-5-20251001` and `claude-opus-4-5-20251101`, so copy them in full. The only 4-series Sonnet on the list is `claude-sonnet-4-6`.